A construction-bidding tool already has an estimating agent that farms out work to a materials helper and a labor helper. Now the team wants a new proposal agent to sit on top and call the estimator, but creating it returns a 400 validation error.

Delegation in Claude Managed Agents (beta) goes one level deep. The estimator has `multiagent` set, the configuration block that lets an agent hand work to others. Naming such an agent in `subagents.predefined_agents` or in `workflows.predefined_agents` fails the request, whether that request creates the agent or updates it.

The team can flatten the design instead. The proposal agent lists the materials helper and the labor helper directly, along with an estimating agent saved without a `multiagent` block. Both lists are part of the `multiagent_20261001` type; on Amazon Bedrock the block accepts only the `coordinator` type.